An RSS script feeds the machine-learning group at a crop-imaging company, and it follows only company blogs. Preprints and forum threads about vision models slip past it, and it has no notion of "just the last week."

The Field monitor quickstart in Claude Managed Agents covers more ground. Its agent, configured with `claude-opus-5-6`, works from two inputs: a topic and a lookback window, meaning how far back to search, which defaults to 7 days. The first step in its instructions reads:

```markdown
1. Search arXiv, Hacker News, lobste.rs, and the high-signal blogs (OpenAI, Anthropic, DeepMind, the well-known substacks) for posts in the window matching the topic.
```

Given vision models as the topic and no other window, the agent is instructed to search those places for matching posts from the past 7 days.